**I inherited an agent harness that calls Claude Fable 5.1 and I suspect it rewrites earlier turns somewhere. Is there a guided way to find and fix that?**

Run `/claude-api preserved-thinking-migration`, a Claude API skill workflow for a harness that already exists. It targets preserved thinking, the check on models like Claude Fable 5.1 that invalidates `thinking` blocks when earlier turns change. The workflow goes scan, measure, fix, re-measure: it finds which edits your harness makes, proves them with the API's own response, fixes them one at a time, and proves each fix the same way. It begins by setting scope, quality bar and baseline, and finishes with two deliverables: the break profile and the changes.